**Q: Can I build a custom Agent Skill from Claude Code, or through the API? I believe both work.**

Both are options. Anthropic's on-demand webinar "Agent Skills: Transform Claude from Assistant to Specialized Agent" lists three ways to create custom Skills: the Skill Creator, the API, or Claude Code. A custom skill is one you build yourself to encode your organization's unique workflows and expertise, as opposed to a pre-built one. Marius Buleandra of Anthropic's Applied AI team presents the session, which offers hands-on guidance for creating Skills. It also gives best practices on three topics: scope, examples, and composition.